**Per-user clone credentials in a self-hosted runner's checkout hook**

*We'd like each Claude Code session on our self-hosted runners to clone as the person who started it. My plan is to look them up by email. Sound right?*

Use `act.sub` as the key instead, and don't require `act.email`. The `checkout` lifecycle hook, which replaces the runner's built-in clone, receives the session token in `CLAUDE_CODE_SESSION_ACCESS_TOKEN`. Verify that token with a standard JWT library against the JWKS endpoint under `CLAUDE_RUNNER_API_BASE_URL`. Your credential service then issues a short-lived clone credential for the identity in the token's `act` claim. One condition applies: behind a self-hosted Agent Proxy, verification works only when the runner registers directly. Self-hosted environments are a public beta for Team and Enterprise plans.